**`Annotated` and `Field` for input ranges in the MCP Python SDK**

`Annotated` from `typing` and `Field` from `pydantic` let a tool in the MCP Python SDK limit a numeric input to a range. In `Field`, the `ge` value is the minimum and the `le` value is the maximum. They are needed because a plain type hint such as `hour: int` checks only the type, so the server would accept hour 99. This parameter accepts only hours 0 to 23:

```python
from typing import Annotated
from pydantic import Field

hour: Annotated[int, Field(ge=0, le=23)]
```